A site reliability engineer tidies up his session list after a week of debugging on a staging server. He deletes each session in the app, then logs in to the server and sees that the conversation records are still in his home directory.

This is how SSH remote sessions behave in Claude Desktop on third-party (3P). The remote host stores the conversations of those sessions, and deleting an SSH remote session in the app doesn't delete its transcript on the remote host.

To remove a transcript, he deletes it on the server himself, from `~/.claude/projects/` in the SSH user's home directory. Files that he attached are in `~/.claude/uploads/` in the same home directory. He should also check his own computer, because Claude Desktop copies these transcripts to the device into folders in `~/.claude/projects/` whose names start with `ssh-`.